**Q: I just added my first local MCP server to Claude Code and it timed out while starting. It seems to be downloading something. Can I give it more time?**

Yes. The timeout means the server took longer than the startup limit, and the first run of a stdio server (one that runs as a local process) can be slow while `npx` downloads its package. Raise the limit with the `MCP_TIMEOUT` environment variable. Its value is in milliseconds, so `120000` allows two minutes:

```bash
MCP_TIMEOUT=120000 claude
```

In PowerShell, set the variable ahead of the command on the same line:

```powershell
$env:MCP_TIMEOUT = "120000"; claude
```

For HTTP servers on versions before v2.1.299, raising the limit may not help, and updating Claude Code is the fix.